**Q: I missed a mistake in something Claude wrote and only caught it too late. Do other people change anything after that, or just try to be more careful?**

Many change how the work is set up. Anthropic's Education Report "How people check Claude's work" recorded 18 meaningful accounts of missing an error Claude had made, across interviews with 129 Claude Academy participants. Half of the people who shared such a story said it changed how they work today, because seeing the mistake taught them how to look for future ones.

Those participants didn't simply check harder, and they didn't become experts in a new field overnight. They restructured their workflows and refined their discernment toolkit, the set of practices they use to validate Claude's work. One example was adding approval gates at each step of a multi-step task.